An OBF token is the credential that lets a Zoom Meeting SDK bot join a meeting "on behalf of" a Zoom user, as described in the Zoom plugin's Linux Meeting SDK bot guide. The bot requests it from Zoom's REST API with a POST call to the user's token endpoint, authenticated with a bearer access token. The JSON that comes back has two fields, `token` and `expire_in`.

```bash
curl -X POST "https://api.zoom.us/v2/users/{userId}/token?type=obf&ttl=7200" \
  -H "Authorization: Bearer YOUR_ACCESS_TOKEN"
```